Export and import between computers lets Claude Desktop users on Claude for Government save their data to a zip file and load that file on another computer. Three requirements apply:

- Your organization allows the move, which shows as an **Export…** button in **Settings > Import & export**.
- Both computers run Claude Desktop 6.6395.0 or later, on the same operating system (macOS, Windows, or Linux).
- You're signed in to the same tenant, meaning your agency's Claude for Government deployment, on both computers.